Amara is writing a history thesis, and her laptop already holds a directory of chapter drafts and reading notes. She wants Claude to work from that material without her attaching documents one at a time.

In Claude Cowork, she can create a classic project with "Use an existing folder", which makes a folder on her computer the context, meaning the material Claude references, for the new project. After selecting the thesis folder, Amara names the project, chooses where to save it on her computer, adds instructions such as her citation style, and attaches any additional files. Clicking "Create" lets her start using it.

If her university provides a Team or Enterprise plan without Chat and Cowork unified, a project created this way stays on that computer and isn't saved to her Claude account.